**`extractFromBunfs()` directory and reuse**

`extractFromBunfs()` extracts the embedded CLI, and version 0.3.309 of the Claude Agent SDK for TypeScript changed it in two ways. Its destination became its own per-user temp directory instead of Claude Code's temp root: `claude-agent-sdk-<uid>`, or `claude-agent-sdk` on Windows. It also began reusing an already-extracted file only when the file's bytes match the embedded binary, replacing the file otherwise.